**Anthropic's advice on next steps in tool error messages**

Anthropic's guide to writing tools recommends error messages that give Claude a specific next step. For a tool on an MCP (Model Context Protocol) server, a developer who is unsure what that step should be can ask who is able to fix the problem. Three answers are common: Claude can fix it, the person using Claude has to decide, or neither Claude nor the person can fix it. The answer determines what the message tells Claude to do.